Temperature in the Claude Console took a new default for newly created prompts on February 24, 2025. The value went from 0 to 1, and Anthropic made the change for consistency with the default temperature in the Claude API. It applied only to new prompts, so existing saved prompts were left unchanged.